MCP limits changed in two places in Claude Code 2.1.295. MCP tool descriptions that the model loads through tool search are now cut at 16,384 characters instead of 2,048. For WebSocket (`ws`) MCP servers, a message over 16 MiB is no longer parsed and closes the connection, which is the limit that the other transports already had.